**Q: I assumed caching was a finishing touch, added once the model is settled. Where does it belong when measuring many latency changes on the Claude API?**

It goes first. In a measured latency search the testing order for each workload is:

1. Measure caching.
2. Sweep model x effort x thinking jointly. Each mix of the three is called a configuration.
3. Measure every remaining change once.
4. Try combinations, meaning sets of those remaining changes switched on together, on the best configurations.

The second step treats model, effort and thinking as a single sweep, so you don't settle the model and then tune effort afterwards. The fourth step is limited to the best configurations, since crossing everything with everything is unaffordable on a real eval.